A cycling coach named Daniel wants a small panel on his phone's main screen that is made to his own design. He doesn't write code, and none of the ready-made options suit him.

He can ask Claude to build one. Such panels are called widgets, and Anthropic announced that users can ask Claude to build custom widgets for their iPhone, iPad, or Android Home Screen. That covers Daniel's Android phone as well as the iPad he keeps at the gym. Two conditions apply. Widgets are available in beta, and they are offered on the Pro, Max, and Ultra plans, so Daniel needs one of those three. To get started, he has to update the Claude app, and then he can ask Claude for the widget he has in mind.